**Evidence from requests, not from source text**

To learn whether a harness changes what it already sent to the Claude API, compare what it actually sent: request N against request N+1. A helper with an unusual shape can rewrite a turn without matching any search pattern, and on preserved thinking models like Claude Haiku 5.5 the reasoning after that edit is still invalidated. The request comparison is called the pair diff and is the default use of `prefix_diff.py` on a capture file. Silence from the script's `--scan` mode cannot stand in for it.